A platform engineer named Tomás wants to call Claude Code from shell scripts on a remote build server. He has been using the desktop app and can't find a way to script it.

He needs the Claude Code CLI, the command-line surface, because scripting and the Agent SDK are available only there. The CLI is the best fit for terminal workflows, scripts, and remote servers. It carries the full feature set, works with third-party providers, and offers computer use on macOS for people on a supported plan. Claude Code Desktop and the IDE extensions give up some CLI-only features in exchange for visual review and closer editor integration. Tomás should install the CLI on the server and script against it there, and he can still open Desktop whenever he wants to look over changes visually.